**Expected error codes when auditing a Linked billing token**

`invalid_request_error` (status 400) and `authentication_error` (status 401) are the passing results of two tests on a customer's OAuth access token in Linked billing, part of Claude Platform OAuth (a Beta Service). The first comes back when a request carries the customer's token but names a different one of your user profiles. The second comes back when you reuse the earlier access token a few minutes after refreshing the tokens. A user profile is the record on your side that a customer's Claude organization is connected to.